On Claude's Pro, Max, Ultra, and Team plans, the default model as of November 12, 2026 was Claude Opus 5.5. Anthropic stated this in an article carrying that date, written to show how the model compares with its other models and how to use it for knowledge work. The title of that article is "Using Claude Opus 5.5 as your daily driver for knowledge work."